The Admin API is the programmatic side of running a Claude Console organization. It exposes, as REST endpoints under `/v1/organizations`, the controls that an admin otherwise operates by hand: inviting users, setting organization roles, creating workspaces and adding members to them, auditing API keys, provisioning service accounts for automation, and reading rate limits. Doing this work by clicking through the Console leaves no record and doesn't scale past a few teams. Calls written once against the Admin API run unchanged in a provisioning script or a scheduled audit job. Individual accounts can't use it.